Claude Platform features are offered across five provider platforms: the first-party Claude API, Claude Platform on AWS, Amazon Bedrock, Google Cloud Vertex AI and Microsoft Foundry. Availability is tracked per feature and per platform, with four possible states. A feature can be GA (generally available), in beta, not supported, or unconfirmed, which means nobody had verified it either way. Data residency through `inference_geo`, for example, is GA on the first-party Claude API and Claude Platform on AWS but not supported on Bedrock, Vertex AI or Foundry.